**Q: Does the Anthropic Python SDK ship its own logging framework, and what's the switch to turn it on?**

There is no custom framework: the Anthropic Python SDK logs through the `logging` module in Python's standard library. The switch is an environment variable named `ANTHROPIC_LOG`, which you set to one of two levels:

- `info` writes one line for each request.
- `debug` writes those lines and adds the request bodies, which means that your prompts land in the logs.

```bash
export ANTHROPIC_LOG=info
```

Treat the `debug` level with care. Beyond prompts, debug output can include credentials, so keep those logs private. If a record of each request is all you're after, `info` provides it.